Some teams want tools ranked by meaning, using semantic search or embedding-based retrieval, when Claude looks for something to call. The Claude API's server-side options, `tool_search_tool_regex_20251119` and `tool_search_tool_bm25_20251119`, don't offer those methods. The alternative is to give Claude a search tool of the team's own, run the retrieval in application code, and return the chosen tools as `tool_reference` blocks for the API to expand in the usual way. This pattern is called a custom tool search implementation.